A backend engineer new to desktop programming notices that his Zoom Windows SDK tool checks for system messages in a tight loop and now uses far more CPU than expected. The Zoom plugin's Windows message loop guide explains the cause. `PeekMessage`, the Windows call he uses to read the message queue, is non-blocking: when the queue is empty it returns immediately instead of waiting. That gives it high flexibility, but a loop around it can spin the CPU. The guide's remedy is a short sleep on each pass:

```cpp
while (!g_authenticated) {
    MSG msg;
    while (PeekMessage(&msg, NULL, 0, 0, PM_REMOVE)) {
        TranslateMessage(&msg);
        DispatchMessage(&msg);
    }
    std::this_thread::sleep_for(std::chrono::milliseconds(100));
}
```

With the sleep in place, he keeps the freedom to test his own condition between passes.